The custodian, for example Schwab, is one of the systems read in Step 4 of the estate-and-tax-brief skill in Claude for Financial Advisors. It supplies each account's actual registration or titling (individual, joint, IRA/Roth or trust, and if trust, which one), the account's owners and their roles, and the named beneficiaries on file where the custodian reports them. A custodian knows accounts, not households, so the skill directs Claude to find the household's accounts first, following the plugin's rule file `partials/rules/account-only-systems.md`.